`managed-agents-2026-04-01` is the beta header for the Claude Managed Agents session event stream, the feature used to send events to a session and stream its responses. The feature has beta status on each of the four platforms that offer it: the Claude API, Amazon Bedrock, Claude Platform on AWS, and Claude Models on Google Cloud (Anthropic managed).